**Q: We make hiring software, and I was curious what the product-legal plugin would bring up if I ran a launch review on it.**

Expect the employment/HR tech overlay, one of the sector-specific lists of regimes in the launch-review skill from Anthropic's claude-for-legal repository. It names Title VII, EEOC guidance on AI in hiring and the ADA. It includes state AI-hiring laws: IL AIVIA, NYC Local Law 144, and CA / CO / UT / NJ analogs under consideration or enacted. For video-interview and keystroke products, it lists state biometric laws (IL BIPA, TX / WA analogs). For background or verification products, it lists FCRA.